When a vault credential doesn't get matched to an agent's MCP server in a setup managed by the beta Anthropic Terraform provider, compare two URLs. One is in the agent's `mcp_servers` entry, and the other is on the credential. The API pairs them by URL and nothing else, so they must be the same. On the `anthropic_beta_vault_credential` resource, the argument that carries the credential's URL is `mcp_server_url`.